# The four label answers and the cost of each verdict

When Anthropic checks an upload through Inference hooks file checks (beta, Claude Enterprise only), the file frame sent to the organization's AI security server summarizes the Microsoft Purview sensitivity label read in `file.sensitivity_labels.type`. One answer, `found`, supplies labels to compare. The other three don't, and each has a different cause.

`unreadable` says that the file can hold a label but Anthropic couldn't read one. Denial blocks old Office files with no label and damaged files. It also blocks encrypted newer Office files and PDFs needing a password or key, when they have no readable label. Allowing it opens a bypass, since a person can trigger the answer by encrypting a file.

`not_checked` says that the read was skipped or didn't finish, and files that can hold a label give it while Anthropic pauses these beta reads. Denial blocks harmless files at times. Allowing it passes labeled files on every skipped or failed read, including failures that a file was built to cause.

`not_applicable` covers kinds of file that Anthropic reads no labels from, such as images and text files. Putting a labeled file in a ZIP file can cause it. The verdict should come from the frame's other fields, and content if sent.

Verdicts are the organization's policy, but the rule must cover `unreadable` and `not_checked`, and should fold unknown values into `not_checked`. This Python helper does that folding:

```python
KNOWN_ANSWERS = {"found", "unreadable", "not_applicable", "not_checked"}

def label_answer(frame):
    answer = frame["file"]["sensitivity_labels"]["type"]
    return answer if answer in KNOWN_ANSWERS else "not_checked"
```

The server then branches on the returned value, which is always one of the four answers.